At a cooking magazine, one agent researches and vets regional food history, and a second writes the article. The editor notices claims in the drafts that the researcher never reported: the writer has been running searches of its own.

In a Claude Managed Agents team (beta), turning off the web tools on a downstream subagent keeps its output grounded in the vetted findings that the coordinator hands over, instead of whatever a fresh search returns. In Python, the writer's toolset sets `enabled` to `False` for both tools:

```python
writer = client.beta.agents.create(
    name="article_writer",
    description="Drafts articles from vetted research.",
    model={"id": "claude-sonnet-5-5"},
    system="You write articles from the findings you are given.",
    tools=[
        {
            "type": "agent_toolset_20260401",
            "configs": [
                {"name": "web_search", "enabled": False},
                {"name": "web_fetch", "enabled": False},
            ],
        }
    ],
    betas=["managed-agents-2026-04-01"],
)
```

The researcher keeps its web access, since each agent has its own tool configuration.